# How to study a process you cannot picture, using Claude's inline visuals

An inline visual is a diagram, chart or tool that Claude draws within its chat answer. The feature runs on claude.ai on the web and in the desktop apps, on all plans while in beta. Mobile is not supported yet.

1. **Identify what is blocking you.** If the concept has moving parts, such as a cycle, a cascade or a sequence that fires in order, a static diagram gives you only one frame of it. If the trouble is a passage that describes a structure, sequence or shape and assumes you can see it, what you lack is the picture.

2. **Ask accordingly.** For moving parts, request the mechanism step by step: "Walk me through one pass of this process. I want to see what happens at each stage." For a passage, paste the text and write, "Here's a passage I can't picture. Draw what it's describing so I can see it." Claude draws what the words refer to.

3. **Prompt for the drawing if only text comes back.** Claude chooses for itself when to add a visual, with no setup on your part, but any form of "show me," "draw this," "can I see that," or "visualize this" triggers one.

4. **Get it moving.** Should the result be static, "make it interactive" or "let me adjust this" is enough to get an interactive version.

5. **Follow the buttons.** Buttons along the bottom of a visual send a follow-up. Click one and a new visual appears underneath. The earlier visual remains in the chat, so you can scroll between the two.